**"The vulnerability detection agent"**

Eugene Yan's April 2026 recipe in the Claude Cookbook builds a vulnerability-discovery agent with the Claude Agent SDK. The agent threat-models a target written in C, hunts for memory-safety bugs using built-in file tools, and triages what it finds into a structured report. The Cookbook files it under the Claude Agent SDK and Cybersecurity tags.